**I'm about to cache a long system prompt on Claude Fable 5.1. Is putting it in the cache free, with charges only on reuse?**

Writing to the prompt cache is billed, and it is the more expensive step. On Claude Fable 5.1, a 5-minute cache write costs $12.50 per million tokens (MTok), and a 1-hour cache write costs $20 / MTok. Both exceed the $10 / MTok base input price. Reading from the cache costs $0.25 / MTok, which is 2.5% of that base price.

For a 100,000-token prompt, the 5-minute write is $1.25, the 1-hour write is $2.00, and each read is $0.025, compared with $1.00 for the same tokens as ordinary input. The 2.5% read rate does not hold for every Claude model.